Graph is the developer productivity product that LaunchNotes offers to engineering teams. It combines data from three tools, GitHub, Jira, and Linear, with analysis from Claude, which LaunchNotes accesses through Amazon Bedrock. Anthropic's LaunchNotes case study says the purpose of this combination is to help research and development (R&D) teams understand the context behind their development metrics.